Brand.ai, whose platform is powered by Claude, automates routine brand management tasks, and co-founder Chelsey Susin Kantor explained what she sees companies gaining from that. "Now you can focus those dollars and humans' energy on growing the brand rather than policing it," she said in Anthropic's case study on the company. The case study says this automation frees creative teams to focus on strategic work.